A developer with a recently created organization may find that its Claude API limits are lower than the standard published figures. Reduced starting limits can apply to accounts that are new or have little usage behind them, as one of Anthropic's measures against fraud and abuse. Building up usage history raises them automatically. An organization in this position has been placed on the usage tier called Evaluation.